**Detecting only subprocesses that Claude Code started**

A CLI may want its `<claude-code-hint />` plugin recommendation to print only when Claude Code launched the process. `CLAUDECODE` is too broad for that, because IDE extensions also set it in integrated terminals. If the CLI can insist on Claude Code v2.1.172 or newer, a narrower signal exists in commands run by the Bash and PowerShell tools and by hooks: `CLAUDE_CODE_CHILD_SESSION`, set to `1` solely in subprocesses Claude Code starts.